# How to Sequence a Cost-Reduction Pass on the Claude API

A cost lever is any change that lowers what a Claude API workload spends. The levers fall into two groups, and the order in which you work through them matters.

**1. Reserve money for measurement.** The baseline run calls the model, and so does the validation pass that follows each lever. All of these runs are billed as real API usage. Work out the expected cost and get it approved, either before each run or once, as a single measurement budget that covers the whole set.

**2. Turn on prompt caching.** Caching leads the list and is never switched back off. Plan where the `cache_control` markers go instead of scattering them by guesswork. A marker defines a breakpoint, and its position should come from the prefix-match invariant (the cache matches on the prefix of a request), from sorting your inputs by how stable they are, from established breakpoint patterns, and from a check against the known anti-patterns.

**3. Apply the remaining free wins.** These are input-token hygiene, loop hygiene, output-token hygiene and batch processing. Like caching, they reduce the bill without lowering the quality of the output.

**4. Consider the tradeoff levers last.** Budgets, effort, model choice and multi-model architectures save money by giving up some accuracy. For each one, put the measured quality cost next to the saving, and adopt it only when the person who owns the workload has explicitly accepted that exchange. A quiet swap of accuracy for a lower bill is never part of the procedure.